**Q: What should my browser toolset methods return in Python? Does the SDK trim long page text for me?**

Each member's signature in the base class, `BetaAbstractBrowserToolset20260801`, gives its return type. A returned string is text for the model, and an action such as a click should return at most one line.

The Anthropic Python SDK does no trimming. It sends the text of a reading member such as `get_page_text` uncut, so your driver has to bound the length itself.

Three members are different: the model does not see what `new_tab`, `switch_tab` and `list_tabs` return. It reads the `browser_state` block instead. Tab details therefore belong in your driver's `_browser_state` report, because anything placed only in those return values never reaches the model.